"Now that the commands run on our hardware, Anthropic keeps nothing, right?" asks a product manager at a sheet-music transcription app. The team has just moved its Claude agent's audio-conversion scripts onto a server in the office.

That conclusion doesn't follow. The move uses self-hosted sandboxes, a beta feature of Claude Managed Agents that relocates tool execution only. Anthropic keeps running the agent, and tool inputs and outputs still flow to Anthropic's side so the model can read results and decide its next step. Such sessions are not eligible for zero data retention (ZDR), and their transcripts persist until you delete them.

One exception exists: self-hosted Managed Agents under Legacy ZDR. Self-hosted Claude Managed Agents means running the whole service on your own infrastructure, not only the sandboxes. Hosting just the worker that runs the scripts, as this team does, leaves the ZDR status at "not eligible."